**Does the Compliance API depend on a member's Security posture access?**

*We're about to call the Compliance API for Security posture data. I assume I first have to give somebody Can view on the page in claude.ai, since the API will check that?*

That assumption is mistaken. The Compliance API does not look at any member's access to the Security posture page when it answers a call. **Can view** and **Can manage**, the settings in a custom role's **Security posture** row, govern what a member can do on the page in claude.ai. Granting one of them to a member, or taking it away, doesn't feed into an access check by the Compliance API, because the API checks nobody's page access.